The Zoom plugin's Meeting SDK web reference gives three resolution tiers for HD video in the Zoom Meeting SDK for Web. In 1:1 calls, video goes up to 1080p. Small groups of 2-4 get up to 720p, and larger meetings are adaptive. The reference also states a key limitation: if a third participant turns video on, quality reverts to standard definition.